# Questions and Answers on MCP's Resource-Not-Found Error Code

**What is SEP-2164?**
It is a Model Context Protocol (MCP) proposal named "Standardize Resource Not Found Error Code". Created on 2026-01-28, it is a Standards Track proposal with Final status, and it standardizes the error for a missing resource on JSON-RPC code `-32602`, known as Invalid Params.

**Which MCP SDKs were already using `-32602` when it was written?**
Only the TypeScript SDK, which called it InvalidParams. The proposal's survey found that the Kotlin SDK returned `-32603` (INTERNAL_ERROR) and the Python SDK returned a generic `0`. The C#, Rust, Java, Go and PHP SDKs returned `-32002`, a custom RESOURCE_NOT_FOUND code. That made four codes across the 8 SDKs with built-in resource handling.

**Five of those SDKs used `-32002`, so why not define that as MCP's own code?**
The proposal argued that a protocol-defined custom code would force all clients to be updated to recognize it. `-32602` already meant the right thing, and JSON-RPC libraries universally understand it. `-32002` also lies in the range `-32000` to `-32099`, which JSON-RPC reserves for implementation-defined server errors.

**What did the MCP specification say before the proposal?**
It recommended `-32002`.

**Is SEP-2164 the place to look up today's rule?**
No. A Final SEP is kept as a historical record of the design as accepted, and changes to the protocol after finalization are not folded back into it. Authoritative requirements live in the current MCP specification and its changelog.